Phone numbers, email addresses and IP addresses carry signals that an organization can use to detect and investigate fraud. The platform on the Claude marketplace that works from those three sources of signals is Trustfull, which describes itself as a fraud intelligence platform. Its listing offers a connector that makes the intelligence available inside Claude.